**Log out: switching Claude Desktop back to the cloud provider**

**Log out**, in the Claude Desktop account menu, begins the switch from Claude Enterprise back to a cloud provider. This works only if the IT team kept the cloud provider available after the migration. After logging out, the user quits Claude, opens it again, and signs in to the cloud provider if Claude asks. Any start while logged out of Claude Enterprise opens Claude with the cloud provider. Work done in Claude Enterprise is kept for the user's return.